A florist's delivery-routing agent already has a secure home for its logins, created months ago. Now the shop signs up with a second courier. The developer wants to drop the courier's token in beside the existing ones and then confirm that it shows up.

With Claude Managed Agents (beta), that home is a vault and each secret inside it is a credential. No new vault is needed. Adding and checking share one path under the existing vault's ID:

```http
POST /v1/vaults/{vault_id}/credentials
GET  /v1/vaults/{vault_id}/credentials
```

The `POST` is CreateCredential, which stores the courier token in that vault. The `GET` is ListCredentials, which lists the credentials that the vault holds, so the new entry can be found there. A raw call to either includes `anthropic-beta: managed-agents-2026-04-01`.